**Q: Where does a memory store show up on disk in a Managed Agents sandbox? My store name has a space and capitals.**

Each memory store (beta) attached to a Claude Managed Agents session is mounted as a directory under `/mnt/memory/`. The directory name is a filesystem-safe slug of the store's display name: it's lowercased, and every run of non-alphanumeric characters becomes a single hyphen. A store called "Demo Memory" therefore mounts at `/mnt/memory/demo-memory/`. In application code, read the exact path from `mount_path` on the session's memory-store resource instead of computing it. Amazon Bedrock is the exception, because agents there reach a store through memory tools the service runs, with no directory mounted in the sandbox.